Testing a VPN gateway, Keiko sends the opening greeting twice on one connection, and the gateway runs its setup code both times. She wonders whether this counts as a defect.

It depends on the protocol, according to the early reachability audit of the attack-surface-analysis skill in the Claude Security plugin for Claude Code. The audit's third gap shape, **out-of-order and repeated transitions**, covers transition messages accepted in an order the protocol forbids, or accepted again where the required ordering permits the transition only once. Such acceptance re-enters code that was supposed to run once.

The condition matters for Keiko: a repeated hello, renegotiation, or re-keying is a gap only where the protocol forbids the repetition. If her protocol permits a second hello, the behavior is not a gap of this shape; if it forbids one, it is a finding.